**Keeping control of a choice while using AI**

A scientist can get real work out of an AI on a hard choice without surrendering the choice itself. The method is to have the AI lay out a model of the decision and then to decide personally. Claude Academy teaches this in a 5-minute lesson, number 19 in AI Fluency for Scientists (beta), titled "Use AI to model decisions, not to decide."